The `ListenersManager` constructor in the email-agent demo (Anthropic's claude-agent-sdk-demos repository, TypeScript) accepts two arguments. The first is an EmailAPI instance that the caller injects. The second is an optional callback that receives notifications raised by listeners, the scripts that react to email events.

```typescript
constructor(emailApi: any, notificationCallback?: (notification: any) => void) {
  this.emailApi = emailApi;
  this.notificationCallback = notificationCallback;
}
```

Leaving out the callback is allowed, but then any `context.notify()` call made by a listener has no effect.